# How Claude Tag scopes access to places

Claude Tag puts Claude in Slack, where people mention `@Claude` in a channel. A connector, which gives Claude access to a connected service, is applied per place. A channel receives a connector from its own page, from its workspace, or from a bundle that applies there. A bundle holds items such as connectors and repositories and has a **Where it applies** list.

This explains a common report: Claude uses a service without trouble in one channel and says it has no access to it in another. The working channel gets the connector through one of the three routes, and the failing channel likely gets it through none.

## Extending a connector

The fix depends on whether a bundle holds the connector.

* **No bundle holds it.** Under **Claude's access**, go to the **Claude's connectors** tab and open the connector's page. Under **Assign access**, pick the credential in the **Access** column of the channel's workspace, or select **Add place** to add the channel itself. Finish with **Save changes**.
* **A bundle holds it.** Add the channel to the bundle's **Where it applies** list instead.

Moving the work to a channel that the connector already covers is also an option.

## Repositories follow a similar pattern

GitHub repositories are granted by place too. A repository can be added on the channel's page, inherited from its workspace or the **Slack** page, or held by a bundle that applies to the channel. To see whether a grant exists, open the channel from the **Channels** tab under **Claude's access** and look for the repository in the channel's **Claude's access** table.